**Request higher limits** is a button on the **Rate limits** page of the Claude Console. For an organization on Claude Models on Google Cloud (Anthropic managed), it opens a form that asks Anthropic for larger rate limits. Every field must be completed: **Which models?**, **Peak tokens per minute**, **What are you building, and why do you need higher limits?**, **Expected monthly spend** (a whole number of US dollars), and **Contact email** (one address). Rough estimates are acceptable for the numeric fields. Click **Send request** to submit.